The billing lead at an orthopedic practice has a stack of visit documentation. Each claim needs codes for what the patient was diagnosed with and codes for what was done, and he wonders whether one tool handles both.

The Claude for Healthcare plugin (GitHub repository anthropics/healthcare) splits medical coding into two skills. For diagnoses, icd10-cm extracts billable ICD-10-CM diagnosis codes from a clinical note. For procedures, procedure-coding assigns CPT and HCPCS Level II procedure codes from clinical documentation. The README describes both skills with the same phrase: they work "the way a professional coder builds the claim." So the question of what condition was diagnosed belongs to icd10-cm, and the question of what service was performed belongs to procedure-coding. Both are included in the single `healthcare` plugin.